The agent definition in Claude Managed Agents (beta) holds the model, the prompt, and the tools. These settings live on the agent and not on the environment, which determines where tools and code run. The definition is therefore identical whether sessions use an Anthropic-managed cloud environment or a self-hosted sandbox on your infrastructure.